An overnight data-migration agent passes `output_config.task_budget.remaining` to the Claude API on each step. Its developer now wants to add summaries of old steps through on-demand compaction (beta `compact-2026-09-04`) and assumes that dropping the field from the one summarizing call will be enough.

It will not. The field causes a 400 in two places: on the compaction request, which carries `"compaction": {"type": "summarize"}`, and on any request that carries the resulting `compaction` block, the signed summary placed at the start of the history.

Since that block stays first on every later request, the restriction lasts for the rest of the conversation once the agent adopts the summary. The request builder should omit `output_config.task_budget.remaining` when it sends the `compaction` field, and also whenever the outgoing messages contain a `compaction` block.